A platform engineer keeps an inventory of the outside services that her team's development tools talk to. A colleague wants to add a database plugin to Claude Code, and she needs the address it reaches so that she can fill in a new row.

The plugin is the SingleStore plugin for Claude Code, made by SingleStore. It includes one connector, listed as "Singlestore", and that connector connects to `mcp.singlestore.com`. This is the host name for her inventory.

The address matches the plugin's description, which names hosted MCP as one of the things it provides. Two of the plugin's slash commands mention MCP directly: `/singlestore-setup` connects to SingleStore via hosted MCP, and `/singlestore-query` goes from natural language to read-only SQL via MCP.